**Faraday and Claude: four stages from raw data to delivered predictions**

Faraday is a customer context platform. Its connector, listed in the Claude marketplace, lets Claude configure and operate a Faraday account through natural-language requests, covering the work from configuration through deployment. A Faraday account is required, and more information is available at https://faraday.ai. The connector's capabilities fall into four stages, each with its own vocabulary.

*Ingestion.* Claude brings in customer, order and event data by wiring up Connections and Datasets. A Connection can lead to a warehouse, cloud storage, a SaaS source or a hosted CSV. A Dataset maps source columns into two forms: Traits, which are per-person, and Streams, which hold events.

*Population definition.* A Cohort is a population described by behavioral and demographic predicates. When Claude defines one, it can draw on Faraday's consumer-data catalog.

*Behavior modeling.* Three kinds of object belong to this stage. Outcomes are propensity models that Claude can train for churn, conversion, LTV (lifetime value) and lead scoring. Claude can also discover Persona Sets and build Recommenders.

*Delivery.* The last stage moves per-person fields and predictions out of Faraday. Claude assembles a Scope, which pairs a population with a payload, and a Target, which sends to a destination. Destinations include ad platforms, ESPs (email service providers), CRMs/CDPs (customer relationship management systems and customer data platforms), data warehouses, files and webhooks.

The short forms of the four stages are ingest, define populations, model behavior and deliver.